**Can I treat the time of a `lapsed` event as the exact moment an attestation ended? And does no `lapsed` event mean it's still in effect?**

Neither assumption is safe. In the Compliance API's `org_security_control_attestation_updated` activity (from `GET /v1/compliance/activities`), the action `lapsed` means a security control attestation was ended automatically and not by an administrator. Two caveats apply. First, the `lapsed` activity can come later than the change that actually ended the attestation, so its timing may trail the real end. Second, a change capable of ending an attestation wasn't always followed by a `lapsed` activity, so you can't count on finding one after every such change.